**Q: I assumed that events from my mod's monitor get buffered after a Stop and replayed once the user types again. I'm not seeing them. How do I turn the replay on?**

The events aren't buffered, so there is nothing to replay. When the user interrupts a running Claude Code turn, such as with Esc or **Stop**, a monitor that your mod had already started keeps running. Claude Code, however, drops the events that the monitor raises until the user's next input, such as a message at the prompt. Your mod can't do anything about the dropped events. This handling of background work after an interruption applies in Claude Code v2.1.304 or later.